**Sessions and plugin installs failing on a self-hosted runner**

Failed sessions and failed plugin installs on a Claude Code self-hosted runner can trace back to a breaking change dated December 10, 2026. In version 2.1.345, Claude Code altered what it hands to git. The operators at risk were those who had swapped git for a stand-in of their own that refuses anything unfamiliar, in other words a custom `git` script.